A finance analyst shares a budget dashboard with a new hire. On the analyst's screen every panel is full, but the new hire reports that one panel shows only an error. The dashboard was made in Claude Cowork in March 2026, and the analyst assumed the link would carry his numbers along.

It is a live artifact, meaning one made in Cowork before August 19, 2026, and a shared live artifact uses the viewer's access, not the sharer's. When the new hire opens it, it connects to her own connectors and data sources. Where she lacks access to an underlying data source, that part shows an error instead of the analyst's data. The thing to check is whether she has access to the data source behind that panel.